After tightening the browser security headers on its site, a knitting-pattern shop finds that people connecting from Claude submit a form and then sit on the same page, never moving on.

With sign-up from your connector, a Signing in with Claude beta feature that offers **Continue with Claude** to people adding a connector, this points to the site's Content Security Policy. If the policy has a `form-action` directive, that directive can block the redirect after a form post. The developer adds two entries to it. One is fixed:

```
https://auth.claude.com
```

The other is the origin of Claude's `redirect_uri`. With both in the `form-action` directive, the developer can rerun the connection from the connector's test page on claude.ai to see whether the browser now leaves the shop's page.